Suppose an SDK client for Claude Platform on AWS was built without error, its request got to the server, and the call was refused. The `workspace_id` may be present but incorrect, or the calling AWS principal may lack an IAM action that it needs. Both are the things to investigate when the status code is 403. A region or workspace ID left out entirely fails earlier, at client construction.